**Q: My team lead told me to go learn about evals for our Claude-based product. I'd love something short. Does Anthropic have a course on that?**

Claude Academy has a course called "Introduction to evals". You'll find it among the Claude Platform courses, in the "Learn more" list at academy.claude.com/products/platform. It is brief, with 4 lessons and 1 quiz, which is the fewest lessons of any course shown on that page. Claude Platform is Anthropic's offering for building Claude into your own products.